Where should an agent look for its input, and where should it put results that you want back? A Claude Managed Agents sandbox (beta) keeps the two apart. Input is mounted read-only, and the `mount_path` that you choose is placed under the uploads directory, so `/data.csv` becomes `/mnt/session/uploads/data.csv`. Results that should appear in the session-scoped Files API list must be written to `/mnt/session/outputs/`, and they can take a short time to be listed after the write ends.